Three Fable models, four Opus models, three Sonnet models and one Haiku model can split an assistant turn over several Messages API requests on Claude Platform on AWS. The Fable versions are Claude Fable 5.2, 5.1 and 5. Opus is represented by Claude Opus 5.6, 5.5, 5 and 4.8, Sonnet by Claude Sonnet 5.6, 5.5 and 5, and Haiku by Claude Haiku 5.5. Together these eleven make up the platform's list for the Resumable Messages beta, which names no Claude Mythos model.